**Q: I'm new to this and my feature ideas are usually pretty fuzzy. What does Anthropic's feature-dev plugin do if I type something vague like the line below?**

```
/feature-dev Add caching
```

Phase 1 of the Feature Development Plugin's workflow, called Discovery, handles this. Its goal is to understand what needs to be built. The phase clarifies the feature request if it is unclear, asks what problem you are solving, and identifies constraints and requirements. It then summarizes its understanding and confirms that summary with you. In the plugin README's example for this same request, the questions are what should be cached (API responses, computed values and so on), what your performance requirements are, and whether you have a preferred caching solution.